Command-line tools and desktop programs can catch the callback themselves when a person signs in with Claude (currently a Beta Service). The developer registers a redirect URI that points at a local host, and three spellings are allowed:

```text
localhost
127.0.0.1
[::1]
```

An app that sends a client assertion may do this, and so may a public client, which sends none. The arrangement is known as a local redirect URI.